**Q: Since every device gets its own Claude API token through App Attest, I figured I can use the token to tell my users apart. Will that work?**

It won't. App Attest tokens carry no end-user identity. When an installation of your iOS or macOS app attests through Apple's service, what gets established is that the caller is a genuine, unmodified build of your app. The person holding the device is not identified.

Any behavior that depends on who the user is, such as showing different features to different accounts, has to be handled in your app. That logic sits alongside the Claude for Foundation Models Swift package (beta, requiring the OS 27 betas), which manages the tokens that authenticate the app itself.